A biostatistician at a small device company is drafting a trial protocol and knows that some participants will skip visits or leave early. She needs to say in advance how the gaps in outcome data will be treated.

The clinical-trial-protocol skill in Anthropic's anthropics/life-sciences repository covers this in its Step 4 file, `04-protocol-operations.md`, under protocol Section 9.4.10, Missing Data Handling. It offers three primary approaches: MMRM (Mixed Model for Repeated Measures), multiple imputation, and LOCF. The author chooses one based on the trial's endpoint and design.

Picking a method is not the whole job. The skill also calls for a rationale that justifies the choice from the missingness patterns expected in this trial and from the literature. Her draft therefore names the method and then explains why it fits her study.